A cost profile and a set of changes are the two things a developer receives at the end of the claude-api skill's full cost review. To reach them, the workflow first fixes scope, quality bar and baseline, and then looks across the project's Claude API usage: request shape, caching, loop structure, output, batching, effort and model. The review is started with this command:

```
/claude-api cost-optimize
```